A Washington tenant attorney suspects the landlord's payment history overstates what her client owes, and a colleague is trying to learn whether an old conviction can come off a client's record. Rising for Justice built two artifacts, interactive tools in the Claude for Legal gallery, for this work, and both are based on D.C. law. Rent Ledger Reviewer helps attorneys find errors in a landlord's rent ledger while preparing an eviction case. Record-Sealing Screener helps attorneys assess whether a client's criminal record is eligible for sealing. For legal aid teams working under state rules, The Access Project built Record Clearance, which helps them work out whether a client's record can be cleared under their state's rules.